**How should I organize Slack channels when Claude is helping on several projects at once?**

Use one channel per project. With Claude Tag, each task runs in its own thread, and keeping a project's threads in a single channel puts them in the same place as the project's working context. The practical payoff is that a glance at the channel shows you the state of the project. This is one of three conventions for keeping your review queue manageable, since Claude runs as many threads as you start while the ones needing your judgment reach you serially. The other two are batching your reviews and marking closed threads with ✅.